**Q: How many supports can go on a single task for a struggling reader when Claude differentiates an ELA lesson? My instinct is to add as many as fit.**

One or two. Anthropic's `k12-lesson-differentiation` skill, which adapts a lesson into below-, at- and above-level versions, has an ELA reference that says: "Cap embedded scaffolds at 1–2 per task." Embedded scaffolds are supports printed on the task itself, such as an organizer, a sentence support or an annotation cue.

The stated reason is cognitive load. With too many supports, students spend their effort navigating the supports rather than engaging with the text or the writing. The skill's ELA rules describe this over-scaffolding as "equally harmful as under-scaffolding."